The head of a small customer support team has two requests for her developer. Agents should be able to ask an AI helper questions from Zoom chat, and routine messages should go out on a schedule without anyone typing them.

The `build-zoom-team-chat-app` skill in the Zoom plugin covers both under its common use cases for Zoom Team Chat. Its integration category contains LLM-powered assistants, database queries, external API integration and file/image sharing. Its automation category contains scheduled messages, auto-responses, data collection and report generation.

The AI helper is therefore an integration, and the timed messages are automation. For the helper, the skill outlines this pattern, where an LLM is a large language model:

```
User Input → Chatbot receives → Call LLM → Send response
```

The developer can also point out that auto-responses and report generation sit in the same automation list if the team wants them later.